**`"decision": "block"` in a Code Mode redaction hook**

`"decision": "block"` alone doesn't hide Code Mode output from Claude. When a Claude Code `PostToolUse` hook on `REPL`, the tool that runs JavaScript in the experimental Code Mode feature, decides to block, it must still print a redacted copy of `tool_response`. Put that copy in the same JSON as the block decision, because without it Claude still reads the original output. The copy takes its usual form:

```json
{
  "hookSpecificOutput": {
    "hookEventName": "PostToolUse",
    "updatedToolOutput": {
      "code": "(await $`cat notes.txt`.text())",
      "result": "deploy token: REDACTED",
      "stdout": "",
      "stderr": "",
      "toolsUsed": ["Bash"]
    }
  }
}
```